`client.beta.files.list` with a `scope_id` returns the files of one Claude Managed Agents (beta) session, including the outputs that the agent wrote to `/mnt/session/outputs/` in a cloud sandbox. Each entry exposes `filename`, `size_bytes`, `downloadable` and an `id` for the download call. In the TypeScript SDK (`@anthropic-ai/sdk` 0.88.0 or later), run this after the turn completes:

```ts
for await (const f of client.beta.files.list({
  scope_id: session.id,
  betas: ["managed-agents-2026-04-01"],
})) {
  if (!f.downloadable) continue;
  console.log(f.filename, f.size_bytes);
  const resp = await client.beta.files.download(f.id);
  const text = await resp.text();
}
```